**Briefing: the agreements and approval behind a contribution to the Anthropic SDK for Rust**

Code offered to the Anthropic SDK for Rust (GitHub repository anthropics/anthropic-sdk-rust) has to meet conditions that involve people and signatures as well as tests. This briefing covers three of them.

**The individual agreement.** Anthropic cannot accept a contribution until its author has signed the Contributor License Agreement, or CLA, whose text is the file CLA.md in the repository. A CLA bot prompts the author on their first pull request, and the author signs by replying to the bot's comment. Each contributor does this one time only, so later pull requests from the same person need no new signature.

**The employer's agreement.** A second document applies under two conditions together: the person is contributing on behalf of an employer, and that employer may have rights in the contribution. In that case the employer should sign Anthropic's Corporate CLA. To arrange it, write to opensource-cla@anthropic.com.

**Maintainer review.** Every pull request requires review from at least one maintainer before it is merged. The rule covers all pull requests, which sets it apart from the CLA: the signature is given once per contributor, while the review is required again for each pull request.

**Where to ask.** The contributing guide sends questions to GitHub, where the contributor opens an issue. Bug reports are filed as GitHub issues too.